A travel-planning agent can look up flights through a function that its developer wrote. Users report that it sometimes says it will check prices and then goes quiet. The loop in the app ends the turn as soon as any response arrives from Claude.

Some Claude API responses are intermediate, and the `stop_reason` field, which states why the model stopped generating, identifies them. A value of `tool_use` means Claude wants to call a tool: the application executes that tool and continues the conversation. A value of `pause_turn` means the model paused and can be resumed, something that comes up in agentic flows. A naturally finished answer carries `end_turn`. The TypeScript loop should therefore branch before showing anything as final:

```typescript
if (response.stop_reason === "tool_use") {
  // execute the tool, then continue
} else if (response.stop_reason === "pause_turn") {
  // resume the paused turn
}
```